# Deciding whether Replay Theater fits your setup

Replay Theater is a mod for Claude Code that shows the file edits of the last turn as a series of diffs in a pane. Four questions cover most of what matters before installing it.

**Do you need a supported product?** Replay Theater is shared as-is as part of claude-code-playground. It is not an official Anthropic product, and no support or maintenance is implied. If you need either, this mod doesn't promise them.

**Are you checking what it brings in?** The mod lists no dependencies, and it has no third-party notices.

**Do you want a lasting record of edits?** The mod doesn't keep one. Its replay is held in memory and belongs to the current session alone. A restart of Claude Code discards it, and so does a reload of the plugin. It suits a review soon after a turn.

**Does another mod draw above your prompt?** The strip above the prompt, called the band, is shared. When a second mod draws there as well, only one of the two shows. Replay Theater uses the band for its end-of-turn hint:

```text
▶ Replay: 5 edits (press r)  [ Replay ]
```

The band also has a second job. When the terminal can't place a pane, the mod draws the replay itself in the band. Its authors left that fallback untested, since the pane was placed at every width they tried, which were 80 and 120 columns. Anyone whose terminal can't place a pane would be relying on a code path that hasn't been exercised.